**The grader `type` key in Claude Code plugin evals**

`type` is the required frontmatter key of every grader in a Claude Code plugin eval suite, which the `claude plugin eval` command runs (Claude Code v2.1.269 or later). A grader is a pass/fail check on what Claude produced during a test case, and `type` selects the kind of check. It accepts exactly six values: `regex`, `tool_used`, `tool_order`, `file_exists`, `llm` and `baseline`. Each value brings its own options, which sit next to it in the frontmatter of a file under `graders/`.

```markdown
---
type: tool_used
tool: Skill
---
```